Four problems that turned up in crawled Zoom docs and the provided SDK package context are collected in one place for people building Zoom Meeting SDK apps on Electron. They are conflicting guidance on Electron versions, modules flagged as deprecated, caveats about when features are available, and a caveat about Python and the build toolchain. The list is the troubleshooting page titled "Deprecated and Contradictions", part of the Meeting SDK skill for Electron in the Zoom plugin for Claude (`partner-built/zoom-plugin` in the GitHub repository anthropics/knowledge-work-plugins).